An IT manager at a publishing house is building an inventory. She knows which add-ons the company created centrally, but editors have also made their own, and she would like to see both kinds and then look closely at any one of them.

The beta organization Plugins API on the Claude platform covers both needs with two GET requests:

```
GET /v1/organizations/plugins
GET /v1/organizations/plugins/{plugin_id}
```

The first, List Plugins, returns the Plugins created under the organization with the newest at the top. It includes those in the organization's own plugin marketplaces and those in members' personal plugin marketplaces, so the editors' creations appear next to the company's. The second, Get Plugin, retrieves a single Plugin by its ID, which is how she examines an entry that catches her attention.